**Task budget sizing begins with an unbudgeted baseline**

A task budget (Claude Messages API, beta header `task-budgets-2026-03-13`) is an advisory token total for an entire agentic loop. Its right size depends on how much work the loop does today, which makes measurement better than guessing. The baseline comes from a representative sample of tasks run with `task_budget` left out. For each task, record one total made of two parts: `usage.output_tokens` summed over every request in the loop, and the tokens of the tool results that the client appended between those requests.